**There's a diagram pasted inside my DOCX file. Claude can look at images, so it'll see that too, right?**

It won't. From uploaded documents that aren't PDFs, Claude extracts text only, so it can't read or interpret images embedded in them. That applies to your DOCX and to other non-PDF formats such as ODT, RTF, HTML and EPUB. You have two ways to get the diagram in front of Claude. Upload it to the chat as its own image file in JPEG, PNG, GIF or WebP format, or provide the document as a PDF of 100 pages or fewer, where Claude analyzes visual elements along with the text.